`migration/manifest.tsv`, the file mapping source paths to target paths in the Claude Code Migration Kit, defines the work queue for Step 3, the translation step. The queue consists of every manifest entry that has no translated file on disk yet, which means reruns resume for free. The kit's translation kickoff prompt tells Claude to use a workflow and to work down this queue in batches, with `[100]` as the placeholder for batch size.